**`forceLoginOrgUUID`, app-behavior keys, and proxy keys after migration**

`forceLoginOrgUUID` and the app-behavior keys may stay in a managed profile after Claude Desktop moves to the Enterprise Admin Console. Although the migration otherwise calls for removing the configuration profile or registry policy, a profile that sets only these keys can be kept. Devices that need a network proxy also keep the network proxy keys.